Karina Kovac knows the readable name of a project label category her team uses in claude.ai and tries putting that name at the end of the lookup URL. She is not sure what the address actually expects there.

The Claude API's Get Project Tag Key endpoint has exactly one path parameter, `project_tag_key_id`. It is a string holding the tag key's ID, and those IDs start with the prefix `tkey_`. The path looks like this:

```
GET /v1/organizations/apps/project_tag_keys/{project_tag_key_id}
```

Karina should substitute the `tkey_` ID for the placeholder. The endpoint is part of the project tags Admin API, in beta for eligible Claude Enterprise organizations, and it needs an organization-level Admin API key with `read:project_tags` and the header `anthropic-beta: ce-project-tags-2026-10-09`.